In a security-training platform that asks for Claude Fable 5.1, one request was refused and a fallback model answered in its place. The reply ignored the line of reasoning built over earlier turns, and the developer fears the conversation's reasoning is gone for good.

The gap is temporary. Preserved thinking determines which thinking blocks, Claude's reasoning from earlier turns, a model can use when they're sent back. After a refusal, none of the permitted fallback models can read the refusing model's thinking, so the fallback model answers without it. Once the conversation is back on the model that was originally requested, Claude reads both models' thinking: its own and the fallback model's.

The app should keep sending the whole conversation, since a switch loses reasoning permanently only if the code removes it. One exception needs care: a turn holding a `fallback` block has its own rule about which blocks to leave out.